`aud_tenant` carries an account identifier that you assign, such as `acme-prod`, in Claude Managed Agents workload authorization grants (short-lived agent JWTs, in beta). If your authorization server uses it, reject any grant that doesn't include it. Check that the account it identifies belongs to the customer that `iss` identifies, and issue the access token for that account.